Marcus operates a Model Context Protocol (MCP) server for a warehouse team. It already pushes `notifications/tools/list_changed` whenever a tool is added. He has heard that responses can now say how long they stay fresh, and he wonders whether he has to tear out his push code first.

He does not. Under MCP proposal SEP-2549 (created 2026-04-09, Final), the time-to-live (TTL) supplements the existing server-push notification mechanism and does not replace it. The two can coexist on one server.

Marcus can keep sending notifications and add `ttlMs`, the freshness period in milliseconds, to his `tools/list` results. A client that receives a relevant notification while the TTL is still active treats its cached response as invalidated and SHOULD re-fetch, whatever time remains. Later protocol changes appear in the current MCP specification and changelog, not in the proposal.